A developer at an energy company writes a quick cURL call to list plugins. The key is right and the URL is right, yet the response is a bad-request error. His shared header template was copied from another project.

The headers are the place to look. In the Plugins API for Claude Enterprise organizations, a request that does not send the `ce-plugins-2026-09-01` beta returns `400` if its `anthropic-version` header is missing or invalid.

A request without that beta also returns `400` in three other cases:

* It sends a beta that the API does not recognize.
* It sends a beta that the organization does not have access to.
* It sends two betas that conflict.

If his call omits `ce-plugins-2026-09-01`, he should confirm that it carries a valid `anthropic-version` header. He should then remove any leftover betas from the template that are misspelled, unavailable to his organization, or in conflict with each other.